Fewer irrelevant chunks near the top of a RAG result list lead to better answers once those chunks are passed to Claude. The Claude Cookbook's contextual retrieval guide, dated September 13, 2024, reported roughly 30-40% fewer retrieval failures at every cutoff it tested on codebases. The strongest gain came in the top five results (Pass@5), where precision matters most, a sign that relevant chunks were also moving up the ranking. That result was credited to adding context to every chunk ahead of embedding, known as contextual embeddings.